A QA engineer reruns the same agent test suite and gets a lower number than last time, though he changed nothing. He can't tell whether something broke. He is working through StockPilot, the agent-decomposition workshop from Anthropic's Code with Claude 2026.

The workshop's eval command-line tool prints a summary line that includes a reference range. Comparing his score against that range tells him whether the number is normal LLM variance, the run-to-run fluctuation of a language model's output, or a real problem. The workshop puts that variance at ±8 points per run. For tasks that failed, the workshop says the **Why** column is the thing to read; on the original agent's F2, for instance, the stated failure is "confidence stated qualitatively". He can then open the session in the Console to see what the agent actually did.